A `key=value` database connection string has a quoting rule in self-hosted Claude Managed Agents. If another key comes after `password` or `sslpassword`, the password goes in single quotes, and each quote or backslash inside it is escaped with a backslash. The password `it's` is written like this:

```
password='it\'s'
```

Other credential rules cover all strings: the username can't contain `:`, and `password=` can't appear inside another value. The password belongs only after the username in a URL, in the `password` key, or in `PGPASSWORD`. The server starts after an upgrade, from any release, only when these rules are met.